`demo_common/` is the folder in the `examples/` directory of Anthropic's anthropics/commerce-agents repository that holds the host code shared by the four demo APIs (retail, travel, telecom and entertainment). In it, `host.py` has the app and middleware, `sessions.py` the session store, `storefront.py` the storefront routes, and `merchant.py` the merchant router. Memory routes and the fixture seeder are in `memory.py`, and the mock-backend helpers are the files matching `*_fixtures.py`.